The type requirement for your own certificate authority (CA) on an MCP tunnel in Claude Enterprise calls for a private, self-signed root. It excludes two kinds of CA, and they fail in different ways. Anthropic refuses a publicly trusted root. An intermediate CA is harder to notice: its upload completes without an error, and then each request fails when the tunnel has no other CA.